**I always thought `bedrock.WithLoadDefaultConfig` was the one way to call Claude on Amazon Bedrock from Go. A teammate says there's another entry point. Who's right?**

Your teammate is right. In the Anthropic Go SDK, Bedrock support lives in one package, but what you call depends on the Bedrock endpoint you target.

```go
import "github.com/anthropics/anthropic-sdk-go/v2/bedrock"
```

* **`bedrock-mantle` endpoint:** use `bedrock.NewMantleClient`, which streams over SSE (server-sent events).
* **`bedrock-runtime` endpoint:** use `bedrock.WithLoadDefaultConfig(ctx)` or `bedrock.WithConfig(cfg)`. These are for the `InvokeModel` API.

So the function you know is still valid, as one of two choices for `bedrock-runtime`. Code aimed at `bedrock-mantle` should start from `bedrock.NewMantleClient` instead.